**Which Anthropic headers does the External Storage delete call take?**

Two are defined for the Claude API's beta Delete External Storage endpoint (`DELETE /v1/organizations/external_storage/{external_storage_id}`). The `anthropic-version` header is an optional string. The `anthropic-beta` header takes an array of AnthropicBeta values. The example requests Anthropic gives for this endpoint, both on the Claude API and on Claude Platform on AWS, send these values:

```
anthropic-version: 2026-10-21
anthropic-beta: efs-2026-10-01
```

Authentication is sent separately from those two. The Claude API example adds `Authorization: Bearer $ANTHROPIC_API_KEY`, while the Claude Platform on AWS example signs the request with SigV4 and includes `anthropic-workspace-id`.